**Q: Our plugin has a hook that posts to a URL, and no MCP server or CLI. I assumed the Plugins API would label its `reach` as `remote`, but it says `privileged`. Why?**

Because `reach`, the field that classifies how far a Plugin's served version reaches, treats every hook the same way. In the Plugins API for Claude Enterprise, `remote` is for versions that declare an MCP server, a CLI, or something that counts as one. A version that is not `remote` is `privileged` if it declares any of these:

- a hook of any type, even one that posts to a URL
- a monitor
- a language server
- settings
- a Claude Code workflow

For the last item, any file in a `workflows/` folder at the Plugin's root counts as a workflow.